A nightly job written by Olu, a site reliability engineer, loops over his company's workspaces and records the service accounts in each. It ran cleanly until a finished project's workspace was archived, and now it stops at that workspace with a 400 error.

That response is the defined behavior. The job calls the Claude API's beta List Service Account Workspace Members endpoint, `GET /v1/organizations/workspaces/{workspace_id}/service_accounts`, and this endpoint returns 400 for archived workspaces.

To audit the memberships of an archived workspace, Olu approaches the question from the service account's side and uses a different request:

```
GET /service_accounts/{id}/workspaces
```

He changes the job so that archived workspaces skip the per-workspace listing and are checked through that request. The per-workspace listing still suits the other workspaces, called with an OAuth access token that has the `org:admin` scope.